The `low` effort level, applied to a single Claude Opus 5.5 agent on the Claude API in place of the default `medium`, saved more time and cost than adding a sentence that time matters and an elapsed-time clock. It also lost more score. In Anthropic's measurements, `low` scored 13.3 points lower on DRACO (deep research), 3.4 lower on Humanity's Last Exam (HLE) and 14.0 lower on an internal set of physics problems. The typical task took 84%, 30% and 47% less time, respectively.